An added host, as distinct from the first host of a Claude Enterprise MCP tunnel install, doesn't store a new connect token at the point where the wrong ID procedure first reaches **Store a connect token**. It waits until a later step sends the operator back there. One such step is **Correct any added host**, part of deploying with your own server certificate on Docker Compose, where a new ID calls for storing a token on that host. Research preview tunnels use this procedure only on release 3.0.0 or later.